**One listed folder, and what it does not confine**

Marcus, an organization owner in Claude for Government, listed a single parent folder for his developers' repositories and wondered whether every repository beneath it needed its own entry. Later, a developer showed him a Code session in Claude Desktop where a shell command had read a file outside that folder.

Both observations follow from how **Allowed workspace folders** works. This Config page setting controls which folders members can pick as a project folder in Claude Desktop, and subfolders of a listed folder are included, so one entry covers the repositories below it. It does not stop the shell commands Claude runs in a Code session from reading files elsewhere on the device. A separate setting, **Block reads outside workspace folders** (Off by default, Claude Desktop 1.46388.1 or later), restricts Claude's file tools in Code sessions, and its effect on shell commands differs by operating system.